A supply-chain manager at a TV shopping company is deciding whether an AI assistant for suppliers would shorten the wait before products go on sale. Anthropic's retail guide reports what happened at Lotte Homeshopping, a major Korean home shopping operator, after it deployed Moni, an assistant powered by Claude through Sendbird. Quality assurance (QA) delays fell by 30-40%. Product launch timelines were reduced across categories. Partners gained 24/7 support, with increased satisfaction scores. Moni produces these results by handling QA inquiries, validating test documentation and guiding partner suppliers through regulatory requirements around the clock, addressing the communication bottlenecks that had delayed launches.